The marketing-monday skill in Anthropic's Small Business plugin defaults to a visual artifact for its weekly growth brief: one HTML page in the house style. The page holds growth stat tiles for the headline numbers, a sentiment-themes panel with verbatim customer quotes, a competitor-changes list that is dated and labeled observed vs. inferred, and a three-actions panel at the end. The chat summary stays in place, since the artifact is additive and never the only copy.